Engineers at a drone mapping company keep one Claude Code conversation going for days. The developer's search index asks only for conversations that began since its last run, so the long ones go stale after their first import.

The fix is `updated_at.gte` on the Compliance API's local session list, which covers sessions on users' machines in Claude Enterprise organizations. It matches sessions whose last inference call (call to the Claude API) is at or after the given time. It can be combined with `created_at` filters, and ordering and pagination stay the same.

```bash
curl --fail-with-body -sS -G \
  "https://api.anthropic.com/v1/compliance/apps/sessions/local" \
  -H "x-api-key: $ANTHROPIC_COMPLIANCE_ACCESS_KEY" \
  -H "anthropic-version: 2026-10-21" \
  --data-urlencode "updated_at.gte=2026-07-09T14:00:00Z"
```

New sessions and messages show up after a short processing delay, typically within minutes. A session absent just after it starts is not necessarily uncaptured.